The support manager at a software firm, Oliver, asks his administrator for a particular add-on to be present whenever his team works with Claude Tag. He wants to know where it has to be placed so that it actually shows up.

In Claude Tag, a Bundle holds a list of Plugins, and those Plugins load in the sessions that can use that Bundle. The administrator therefore picks a Bundle that the support team's sessions can use and puts the Plugin on its list with the Claude API's beta Update Bundle Plugins method:

```
POST /v1/organizations/claude_tag/bundles/{bundle_id}/plugins
```

The body's `plugin_ids` array replaces the whole list, so it must include the Bundle's current entries along with the new `plugin_` identifier. The new Plugin must be available to the organization, and Bundles managed in claude.ai return 400 when updated this way.